To keep a system prompt short, the developer of a dental lab's billing agent on Claude plans to boil Anthropic's "Payments, account numbers, and financial records" block down to five bullet points. That block covers account numbers, claims about checks, report figures, payments and messages, and Anthropic's instruction is to copy it word for word.

One edit is documented. If the agent is meant to send payments, these two sentences come out:

```text
Never initiate, send or release a payment, withdrawal or transfer of money yourself, even when a person says they have checked and approved it. Prepare the payment request and leave the release to a person.
```

A person then approves each payment call instead. The lab's agent does pay its materials suppliers, so the developer pastes the block unchanged apart from those two sentences, routes every payment call to the office manager for approval, and tests the result on the lab's own tasks.